Tomás joined an accounting software team last week. His first task is to write down where the team's bookkeeping agent gets its folders of extra know-how, and nobody remembers whether they come from cloud storage or a local directory.

He can read the agent with the Anthropic Terraform provider, currently in public beta. Its `anthropic_beta_bedrock_agent` data source retrieves a Managed Agents agent on Amazon Bedrock, and its `skills` list describes the folders of skills available to that agent. The list does so through two read-only nested attributes. One is `s3_mount`, which describes an S3 folder mounted in the sandbox. The other is `sandbox_path`, which gives a folder by its absolute path. Printing the whole list shows him what is recorded.

```hcl
data "anthropic_beta_bedrock_agent" "books" {
  agent_id = var.agent_id
}

output "skills" {
  value = data.anthropic_beta_bedrock_agent.books.skills
}
```